**Several files setting `spinnerTipsOverride` in Claude Code**

*Question:* My company's managed settings define custom spinner tips. If I add my own in user settings, do theirs overwrite mine?

*Answer:* They don't. When more than one settings file sets `spinnerTipsOverride`, Claude Code shows the tips from all of them. The fields `tipsFile`, `label`, and `excludeDefault` are resolved differently: each one comes from the highest-precedence source that sets it, choosing among managed settings, the `--settings` flag, and user settings. The choice is made field by field. If managed settings set only `label` and your user settings alone set `excludeDefault`, Claude Code uses the managed label together with your `excludeDefault` value. `tipsFile` and `label` require Claude Code v2.1.247 or later.